The Mitratech Legal plugin, which connects Claude to Mitratech TeamConnect, includes search and summary abilities. According to its Claude marketplace listing, the plugin lets Claude find and summarize matters, contacts and other TeamConnect records. The same listing says that Claude can use the plugin to list the approval requests that are waiting on the user.